Whose identity does Claude use when it reads errors from Sentry in Claude Tag? It uses its own. The access does not come from the credential of a person, such as the member who mentions @Claude in a thread. That is how the Claude Tag Sentry connector is designed: it connects through a credential set up for Claude and saved with the connector.